The platform lead at a logistics routing company is preparing to encrypt Claude Platform data with the company's own key. He has heard that a sign-off from Anthropic is needed and can't tell whether his organization already has it.

The sign-off is approval for Access Transparency, the feature that records human access to covered content by Anthropic personnel. An organization should have it before attaching a customer-managed encryption key (CMEK). Enterprise Frontier Safeguards and Enterprise Data Controls both include that approval, so an organization with either one already holds it. An organization with neither asks its Anthropic account representative for the approval.

Approval and activation are separate things. Being approved doesn't by itself turn on Access Transparency, so the lead shouldn't treat the approval as evidence that the feature is running for his workspaces.